# How to let Claude see images from remote MCP tools on the Messages API

This procedure turns on a beta that Anthropic announced in the Claude changelog on December 18, 2026. With it, when a tool on a remote Model Context Protocol (MCP) server includes an image in its result, the MCP connector on the Messages API delivers that image to Claude.

**1. Check that the beta covers your setup.** It is meant for developers on API accounts whose Messages API requests connect directly to remote MCP servers.

**2. Send the beta header.** The value that turns on image passing is:

```
mcp-client-2026-11-21
```

The date inside the identifier, 2026-11-21, is different from the announcement date of December 18, 2026, so copy the value exactly as written above.

**3. Make it the only MCP beta header.** Anthropic's instruction is to "send mcp-client-2026-11-21 as your only MCP beta header." If your request already carries another MCP beta header, replace it with this one so that the two are not sent together.

**4. Call a tool that returns an image.** Suppose your remote server has a tool that produces a chart. With the header in place, the connector passes the chart image from the tool's result on to Claude, which gets the actual image.

As of the December 18, 2026 announcement, this behavior has beta status.